**Q: My reading is that instructions on a Slack channel get added to the broader Claude Tag instructions rather than replacing them. Have I got that right?**

You have. For a Slack channel set up for Claude Tag, instructions for Claude add up across settings levels: the text of every level that sets them is joined, broadest first. This differs from `enabled`, `environment_id`, `guest_policy` and `model`, where the nearest level that sets the value decides.

In the Anthropic Terraform provider, the `anthropic_beta_claude_tag_slack_channel` data source exposes the text as the string `settings.instructions`. Set `include_inherited = true` to read what applies in the channel once the levels above it are taken into account. The list `sources.instructions` names every level that contributes text, in the order that the text is joined.